# What each `SettingSource` value points to (Python Agent SDK)

Each `SettingSource` value in the Python Agent SDK names one settings file that the SDK can load through the `setting_sources` option.

| Value | Meaning | File |
| :- | :- | :- |
| `"user"` | Global user settings | `~/.claude/settings.json` |
| `"project"` | Shared project settings, version controlled | `.claude/settings.json` |
| `"local"` | Local project settings | `.claude/settings.local.json` |

The local file is gitignored when Claude Code saves a setting to it.